# Worked example: following `get_alerts` calls through a Ruby MCP server

This walkthrough traces the `get_alerts` tool of the example weather server for the Model Context Protocol (MCP), built with the Ruby MCP SDK. The tool's input schema requires one string, `state`, described as "Two-letter US state code (e.g. CA, NY)" and bounded by `minLength: 2` and `maxLength: 2`. A call with `"California"` breaks the length limit, and the SDK rejects it before the tool's code runs.

A call with `"ny"` passes and reaches these lines:

```ruby
NWS_API_BASE = "https://api.weather.gov"

# inside call
state_code = state.upcase
data = make_nws_request("#{NWS_API_BASE}/alerts/active/area/#{state_code}")
return error_response("Unable to fetch alerts for #{state_code}.") unless data.is_a?(Hash) && data["features"]
```

The code becomes `NY`, and the request goes to `https://api.weather.gov/alerts/active/area/NY` at the National Weather Service. The helper `make_nws_request` returns parsed JSON, or `nil` on failure, and `error_response` builds a tool result marked as an error. Three outcomes follow.

1. **The reply is not a Hash with `features`.** The caller gets the error "Unable to fetch alerts for NY."
2. **`features` has entries.** Each one is mapped to an alert hash, the helper `format_alert` renders each as lines of text, and the blocks are joined with a `---` separator.
3. **`features` is empty.** This counts as success. The text reads "No active alerts for NY." and the structured `alerts` array is empty.

The last two outcomes share one exit, which pairs readable text with structured data:

```ruby
text = if alerts.empty?
  "No active alerts for #{state_code}."
else
  alerts.map { |alert| format_alert(alert) }.join("\n---\n")
end

MCP::Tool::Response.new(
  [{ type: "text", text: text }],
  structured_content: { alerts: alerts }
)
```